A publishing house runs a script that flags accepted security risks saved without an explanatory note. It flags all of them, although an administrator can see notes on the Security posture page. The script tests the `comment` field from the Compliance API's Security posture results endpoint, `GET /v1/compliance/organizations/{organization_id}/security_posture`.

This endpoint does not return comments on attestations, the statements people save about controls, even when the page displays one. Each `comment` comes back `null`, and the top-level `comments_status` field is either `not_enabled` or `not_permitted`. Neither a `null` comment nor `not_enabled` shows that a note is absent. The fix is to report "comment unknown" in these cases. In Python, with `posture` as the parsed response:

```python
if posture["comments_status"] != "available":
    print("Comments were not read; a null comment proves nothing.")
```

A reviewer who needs a note's text can check the Security posture page.